When several controls disagree about the prompt cache lifetime of Claude Code's requests outside the main conversation (subagents, workflows, compaction, session titles), precedence settles it. `FORCE_PROMPT_CACHING_5M` always prevails. Below it is `CLAUDE_CODE_SUBAGENT_PROMPT_CACHE_TTL`, and below that the settings key `subagentPromptCacheTtl`, which needs v2.1.242 or later. `ENABLE_PROMPT_CACHING_1H`, the control that requests a one-hour lifetime for every request, ranks under the key, so a `"5m"` value in the key takes priority over it.